**Ruby: turning a stored hash into a Claude message object**

*I have role and content in a hash and used to hand it straight to `MessageParam.new(hash)`.*

Add a double splat. In Ruby SDK v2 (Claude API version `2026-10-21`), `Anthropic::MessageParam.new` accepts keywords only, and it returns an instance of the class for the given role. You can also build that class directly, with no `role:`.

```ruby
Anthropic::MessageParam.new(**hash)
Anthropic::MessageParam.new(role: :user, content: "Hello, Claude")
Anthropic::UserMessageParam.new(content: "Hello, Claude")
```

Check your stored data as well. `MessageParam.new` raises an `ArgumentError` when `role:` is absent, or when it isn't one of the three roles (user, assistant, system).